Permits, crane bookings, concrete orders, punch lists: a construction site assistant has a tool for each. To avoid sending all of them up front, the developer wrote a keyword matcher that guesses which definitions to include, and it often guesses wrong.

The Claude API has a property for on-demand loading. Add it to each tool that doesn't need to be present from the start:

```json
"defer_loading": true
```

A deferred tool is excluded from the initial system prompt. It loads when tool search, a server tool with the types `tool_search_tool_regex_20251119` and `tool_search_tool_bm25_20251119`, returns a `tool_reference` for it.

A tool with `defer_loading: true` can't also carry `cache_control`, and the wait tool rejects `defer_loading` with a 400 error. On the computer use and browser use toolsets, the setting goes on each member inside `configs`.